Priyanka teaches a programming course from a Windows desktop. She runs a Claude Code plugin install while another program has the plugin's installed files open, and the install fails. She worries that she now has a half-replaced plugin.

During an install, Claude Code downloads a fresh copy of the plugin and moves it into that version's folder in the plugin cache. On Windows, when another program holds the installed copy itself, the failure message takes a particular form. It says that the copy `could not be replaced`, and it adds:

```text
It was not replaced and the new copy was discarded
```

This wording means the version Priyanka had is still installed, and only the fresh download was thrown away. To complete the install, she closes other Claude Code sessions, editors and terminals that are using the plugin's folder in the cache, then runs it again.